`routes` is the map in the proxy config that ties a name to an MCP server in the Claude Platform MCP tunnels quickstart (research preview). Its one entry points `echo` at the sample server on `http://hello-mcp:9000`, which Claude reaches at `https://echo.<your-tunnel-domain>/mcp`. The same file, `config/mcp-proxy.yaml`, also sets the listen address, the tunnel domain and the TLS file paths. On macOS or Linux it is written with:

```bash
cat > config/mcp-proxy.yaml <<EOF
listen_addr: ":8080"
tunnel_domain: ${TUNNEL_DOMAIN}
tls:
  cert_file: /data/tls.crt
  key_file: /data/tls.key
routes:
  echo: http://hello-mcp:9000
EOF
```